# Why a bucket that passed activation can fail at attach

Customer-owned storage in Enterprise Frontier Safeguards (beta) is set up in stages through the Admin API. You register a bucket, activate it, and then attach it, which sets a workspace to use it. Passing activation doesn't guarantee a successful attach, because Anthropic looks at the bucket again, and the bucket's default encryption key may have changed in the meantime.

On Amazon S3, consider a bucket that was activated and that no workspace uses yet. Anthropic checks it again when the attach request arrives. If its default encryption key has changed since activation, the attach is refused.

Google Cloud Storage applies the comparison on every attach to a workspace: the current default key must be the key that the bucket had at activation. The setup file sets that key, so it should be left alone. A mismatch produces a 400 error in which `error.details.error_code` is `storage_verification_failed` and `error.details.failed_checks` includes an `encryption` check. Seeing that pair on a Google Cloud Storage attach tells you that the default key has moved away from its activation value.

Recovery on Google Cloud Storage means putting the original key back. Apply the setup file again, working from the same folder and supplying the same values. Read the plan and confirm that it destroys nothing. After that, send the attach request again.

Restoring the default doesn't re-encrypt anything. Objects that were written while the other key was the default remain encrypted with that other key, so it has to stay enabled.